Rahul, a bioinformatician, asked Claude Science in Claude for a variant file covering a whole genome. He expected a genome track where he could jump to a position and zoom in on variants. On his computer, the `.vcf` file opens as text instead, and he notices it is well over 10 MB.

File size is the likely reason. When a Claude Science result opens as text and the file exceeds 10 MB, the remedy is to ask Claude for a smaller file. One region of the genome is a good example. Rahul asks for only the variants in the region around the gene he is studying, then selects that smaller file in Claude's answer to explore it in the interactive viewer.